Claude Managed Agents can add an unfamiliar entry to the usage report of the legacy Usage and Cost API. Usage from some Managed Agents sessions, though not all of them, is reported under a service account that Anthropic manages, with an ID in the form `svac_...`. A Claude Console organization did not create this account, and it is not listed with the service accounts that the organization created itself.